**Switched from a Mac to Windows, and `~/.config/anthropic/` isn't there after signing in with `ant`. Did the login fail?**

Probably not; the default folder differs by operating system. The `ant` CLI for the Claude API stores the profile from `ant auth login` under `$ANTHROPIC_CONFIG_DIR`. The default is `~/.config/anthropic/` on Linux and macOS and `%APPDATA%\Anthropic` on Windows. Inside that directory each profile has two files:

```
configs/<profile>.json       # settings
credentials/<profile>.json   # tokens
```

Look in `%APPDATA%\Anthropic` on your new machine, unless you have set `ANTHROPIC_CONFIG_DIR` to some other path. On Linux and macOS, one more case applies: with `XDG_CONFIG_HOME` set, `ant` uses `$XDG_CONFIG_HOME/anthropic`. The `Config dir` value in `ant auth status` tells you which directory is in use.